Over a year, a platform team has written dozens of custom helpers for Claude Code, each introduced by a long explanation full of checklists. Now Olu, who maintains them, sees a warning from Claude Code about them.

These helpers are subagents, and the long explanations sit in their `description` fields, which Claude uses to decide when to delegate. Claude Code shows a warning when the combined descriptions of your subagents exceed 15,000 tokens. The total covers subagents other than the built-in ones.

The fix has two parts. Olu trims each `description` field to a short, clear statement of when the subagent applies. Then he moves the checklists and other detail into that subagent's system prompt, the Markdown text below the frontmatter in its file. A system prompt only loads when its subagent runs, whereas descriptions take up context.